The Download Plugin Version Archive endpoint (`GET /v1/organizations/plugins/{plugin_id}/versions/{version}/content`) in Anthropic's Plugins API for Claude Enterprise puts the archive itself in the response body, labeled `Content-Type: application/zip`. It is delivered as an attachment, and the attachment's filename comes from the Plugin's name. Because that filename is not unique, it is a poor choice for files saved to disk. Build the saved name from the `plugin_id` and `version` values in the request path instead.